A scheduling assistant reads a user's calendar without trouble at first, then loses access partway through the day. Reconnecting the account restores it for a while, and the support team has started telling users to do exactly that.

The pattern points to OAuth token refresh on a self-hosted Claude Managed Agents server. Renewing an expiring token involves the provider's token endpoint, and on a self-hosted server the refresh needs that endpoint's host to be an allowed host. If it isn't allowed, the agent loses access when its token expires.

The developer should find the host of the calendar provider's token endpoint and allow it on the server. That setting addresses the expiry itself, which repeated manual reconnection only postpones.